"Delegation as Default" is the decision-making principle of SEP-2148, the Model Context Protocol (MCP) Contributor Ladder created on 2026-01-15. It says that decisions belong at the lowest appropriate level, which lets the project move quickly and keeps Core Maintainer bandwidth free for cross-cutting concerns. A role-holder who is in doubt should make the decision at their own level and document it. Escalation is meant for three cases only: being blocked, a decision with project-wide implications, or an explicit process requirement.